Every Monday someone hands Dana, an operations analyst who knows some Python, a spreadsheet export and asks what is interesting in it. She spends the morning making charts and pasting them into a write-up, and she wants a worked example that automates the job.

The Claude Cookbook tutorial "Build a data analyst agent with Claude Managed Agents", published April 8, 2026, does this. It turns an uploaded CSV, or a zip of CSVs, into a narrative HTML report with interactive charts. It runs on Claude Managed Agents, Anthropic's hosted agent runtime, using a sandboxed environment and file mounting, which places the uploaded file at a path inside the container. The Python notebook setup installs two packages and picks the model `claude-sonnet-5-5`:

```python
%pip install -q "anthropic>=2.0.0" python-dotenv

from anthropic import Anthropic
from dotenv import load_dotenv

load_dotenv()
client = Anthropic()
MODEL = "claude-sonnet-5-5"
```

Dana can swap her own export for the 50-row sample CSV, and the remaining steps stay identical.